**When no remote on a Server Card fits the connected URL**

Suppose you connect to an MCP server at a URL that none of its Server Card's remotes produce, even after their `{var}` templates are filled in. The MCP Inspector web client counts the absence of a match as a difference of its own. Where one remote's filled URL does equal the connected URL, the Inspector checks whether that remote's transport type agrees with the live connection. A Server Card is the server's published JSON description, and this check, available since Inspector 2.21.0, is labelled **The remote** among the card comparisons in **Connection Info**.